**Worked example: comparing three baseline items with `jq`**

A company's written baseline for one Claude organization lists 90-day chat retention, content redaction on, and `10.0.0.0/8` among the allowed IP ranges. An analyst with no administrator Console access checks it using the Claude Compliance API's effective organization settings endpoint, which exists for this kind of attestation and also covers single sign-on enforcement and session-duration controls. The response has been saved as `settings.json`.

Retention arrives in a row of type `data_retention`:

```bash
jq '.settings[] | select(.name == "data_retention_periods") | .value.chat' settings.json
```

A match with the baseline prints:

```json
{
  "type": "fixed",
  "timescale": "day",
  "duration": 90
}
```

All three fields matter, since `duration` is meaningful only together with `timescale`.

Redaction is the `boolean` row `content_redaction_enabled`, and the ranges are in the `string_list` row `ip_allowlist_ip_ranges`:

```bash
jq '.settings[] | select(.name == "content_redaction_enabled") | .value' settings.json
jq '.settings[] | select(.name == "ip_allowlist_ip_ranges") | .value' settings.json
```

The analyst looks for `true` from the first command and for `"10.0.0.0/8"` in the array from the second. If a command prints nothing, the row was omitted, which signals a setting that this organization's administrators can't control. It should not be logged as off.

Suppose the baseline later adds two more items. Both depend on another feature, so the analyst notes the condition beside each:

- `code_execution_network_egress_enabled` reads `false` as long as code execution is off.
- `sso_provisioning_mode` displays a configured SCIM (System for Cross-domain Identity Management) mode only during the time that directory sync is enabled.

A mismatch on either item may therefore trace back to code execution or directory sync, not to the setting named in the row.